An engineering lead at a tutoring company notices that each developer troubleshoots the team's Linux Zoom client in a different order. He wants one sequence that everyone follows before escalating a bug.

The Zoom plugin in Anthropic's `knowledge-work-plugins` GitHub repository supplies one in its "Meeting SDK Linux 5-Minute Preflight Runbook", which is meant to be used before deep debugging. The checks run in this order:

1. Confirm the integration surface, meaning that this really is a Meeting SDK embed on Linux.
2. Confirm the required credentials.
3. Confirm the lifecycle order of initialization, authentication, joining and event handling.
4. Confirm event and state handling.
5. Confirm cleanup and upgrade posture.

Two shorter tools follow those five checks. Quick probes test whether basic flows work, and a fast decision tree maps common symptoms, such as 401 errors, to likely causes.